**Q: Simplest guard against connecting twice to one Zoom RTMS stream?**

Track active sessions in a `Map` keyed by the stream's ID, `payload.rtms_stream_id`. The RTMS skill of the partner-built Zoom Plugin for Claude gives this pattern in its troubleshooting guide:

```javascript
const activeSessions = new Map();

function handleRTMSStarted(payload) {
  const streamId = payload.rtms_stream_id;
  
  if (activeSessions.has(streamId)) {
    console.log('Already connected, ignoring duplicate');
    return;
  }
  
  activeSessions.set(streamId, Date.now());
  connectToRTMS(payload);
}

function handleRTMSStopped(payload) {
  activeSessions.delete(payload.rtms_stream_id);
}
```

On an RTMS started event, a stream ID that is already in the map is ignored as a duplicate. Any other ID is added to the map first, and then the app connects. On an RTMS stopped event, the handler deletes that ID from the map.